Production spend roughly doubles during one stage of a Claude API cost rollout: the period when the configuration that won on the eval is exercised against live traffic ahead of the switch. Once the switch is made, the eval stays on, and the usage and cost reports verify the savings wherever traffic can be attributed to the application, something a shared API key may prevent. The expensive pre-cutover stage is the shadow-run.